A portfolio manager at a drug company complains that technical reports reach her either as clipped notes or as unbroken blocks of text. The copy-editing prompt in Anthropic's Clinical Trial Forecast skill names exactly these two faults: prose that is too terse, and paragraphs that are walls of text.

For the walls, Claude is told to break every long paragraph into paragraphs of 2–4 sentences. Each makes one point and opens with a plain-language sentence saying what the paragraph establishes. For terseness, fragments and stacked parentheticals become full sentences that say what the fact means for the forecast, following this pattern:

```
In <trial>, where …, <n> of <N> placebo patients (<x>%) …, which is why …
```

Citations stay in their bracket form and go at the end of the sentence.